**Questions and Answers: Getting an Unreal App into a Zoom Meeting**

These answers follow the Meeting SDK Unreal 5-Minute Preflight Runbook from the partner-built Zoom plugin in Anthropic's knowledge-work-plugins repository.

*Does the runbook cover an app that only uses a REST `join_url`?*
Its first check is that the integration is a Meeting SDK embed path for Unreal, as opposed to a REST `join_url` only. The checks that follow concern the embedded SDK.

*Should a custom interface be built first?*
No. The advice is to start on the default/full UI and switch to a custom UI once join/start is stable.

*Do any platforms need more checking?*
Wrapper platforms do. The runbook names Web, React Native and Electron as needing additional runtime and bridge checks.

*Which credentials must be ready?*
Three groups are listed: the Client ID and Secret of the Meeting SDK app, a Meeting SDK signature/JWT generated on the backend, and the meeting identifiers (`meetingNumber` and password). A ZAK is added for host start flows when needed.

*The interface appears, but the join never succeeds. What is wrong?*
The runbook's decision tree attributes this symptom to a wrong role, ZAK or password field, or to meeting data that is invalid.

*Does role matter after the join?*
It does. Meeting and session state changes should be correlated with each participant's identity and role.

*What else needs care during a meeting?*
Reconnects and waiting-room transitions need explicit handling. Handlers of every listed kind (callback, promise and event) should be idempotent, so that running one again does not repeat its effect. The stated reason is to avoid duplicate actions.